**Q: A colleague told me the protocol template in Anthropic's clinical-trial-protocol skill mandates an 80% adherence cutoff for the per-protocol population. Is that a hard rule?**

No, the 80% figures are an example. Section 9.3 of `FDA-Clinical-Protocol-Template.md` in anthropics/healthcare defines the Per-Protocol Analysis Dataset as a subset of the participants in the full analysis, or Intention-to-Treat (ITT), set. The subset consists of those who complied with the protocol sufficiently to ensure that their data would be likely to represent the effects of the study intervention according to the underlying scientific model. To illustrate this, the template mentions participants who took at least 80% of study intervention for 80% of the days within the maintenance period.